**Searching, inspecting and updating transactions as an admin in Claude**

Finding a transaction, examining it and changing it each have a matching admin tool name in the Navan plugin listed in the Claude marketplace. Search corresponds to `expense___admin_searchTransactions`, and updating to `expense___admin_updateTransaction`. For a closer look, Navan lists `expense___admin_getTransactionDetails` and `expense___admin_getTransactionActivity`. Receipts have two tools of their own: `expense___admin_getTransactionReceiptDownloadUrl`, named for a download link, and `expense___admin_getTransactionReceiptOcr`, named for OCR, meaning optical character recognition.